**Memo to an engineering manager: scoping the sandbox API work**

You asked whether we can postpone this because nothing is broken. We shouldn't. Our agents run on Claude Managed Agents, a beta enabled with the `managed-agents-2026-04-01` header, and some scripts in our `limited` cloud sandboxes call the Claude API directly. The API rejects some calls from such sandboxes. Until December 14, 2026 it still accepts many of the affected ones, so today's successes prove little, and the moves should land before that date.

**Scope.** Two sets of calls leave the sandbox whether or not they currently succeed: those made with a key that another organization owns, and those that fail with a key from any organization.

**The shortcut we are declining.** Someone will suggest replacing the other organization's key with an API key or access token from the organization that runs our sessions. Sandbox calls made with such a credential fall outside the agent's tool settings, approvals and budget, so that swap isn't a fix.

**Where the effort goes.** When the agent needs a result mid-session, we build a narrow custom tool, which our application runs and whose input it checks. A self-hosted worker moves to our own infrastructure. Calls that pass work between agents may suit multiagent orchestration and will be assessed separately. Whatever fits no other category runs on a developer's machine, in CI or on our servers.

**Definition of done.** Each API key owned by another organization is deleted from every place we searched: files, repositories, agent prompts, deployments and vault credentials. We then repeat the same search. The project closes when it finds no such key and no sandbox code making a listed call.